To fetch the pricebook as a downloadable file, look up a Zoom product or offer, or retrieve the Zoom Product Catalog for a Zoom Partner, an app needs just one granular OAuth scope. These three calls make up the Product Catalog group of the Zoom Commerce API, and the oauth skill of the Zoom plugin for Claude lists the same scope against each of them:

```
zoom_commerce:read:product_catalog:admin
```